A language-exchange app lets administrators pick the model behind its moderation agent from a dropdown. The developer needs the valid Opus, Sonnet and Haiku IDs, so that tool-approval rules work whichever one is chosen.

Those rules are permission policies in Claude Managed Agents (beta, header `managed-agents-2026-04-01`). From these three families, the supported models are:

- Opus: `claude-opus-5-6`, `claude-opus-5-5`, `claude-opus-5`, `claude-opus-4-8`, `claude-opus-4-7`, `claude-opus-4-6`, `claude-opus-4-5-20251101`
- Sonnet: `claude-sonnet-5-6`, `claude-sonnet-5-5`, `claude-sonnet-5`, `claude-sonnet-4-6`
- Haiku: `claude-haiku-5-5`, `claude-haiku-4-5-20251001`

Two IDs carry a date suffix, `claude-opus-4-5-20251101` and `claude-haiku-4-5-20251001`, and the dropdown should store them in full. The chosen ID goes in `model` when calling `client.beta.agents.create()` in Python. Fable and Mythos models are supported as well.